**`/mnt/user-data/` paths in specialist system prompts**

`/mnt/user-data/case_studies/` and `/mnt/user-data/pricing_rules.md` are the locations of the case-study library and the pricing rules in the Claude Cookbook multiagent recipe for Claude Managed Agents (beta). The specialist subagents that read files find them because their system prompts state the paths. The case-study picker's prompt opens with:

```
The case study library is in /mnt/user-data/case_studies/. Each file is one customer story.
```

The first sentence of the pricing modeler's prompt serves the same purpose:

```
Pricing rules are in /mnt/user-data/pricing_rules.md.
```